**If we build a custom Claude Cowork plugin, we can keep it inside our company instead of publishing it, correct?**

Correct. A custom-built Claude Cowork plugin can stay private to your organization. Publishing is the other option: you can put the plugin on a marketplace so that others can install it. In either case the plugin is a folder your team builds for its workflow, which can include skill files, slash commands, subagents, and a manifest listing the MCP servers it depends on.